**Q: Am I right that Claude shows me the cost of a scripted QuickDesign video before any credits are spent?**

Yes. The QuickDesign skill (quickdesign plugin, anthropics/claude-plugins-community) tells Claude to always include the duration and cost math in its plan summary: word count, total seconds, number of segments, and the seconds and credits for each segment. Its template reads:

> "Script: 47 words → ~24s total speech → 2 segments. Seg 1: 24 words / 12s (480cr). Seg 2: 23 words / 12s (480cr). Total Seedance: 960cr. OK to proceed, or want to adjust duration / pacing?"

Here "cr" means credits. You can override the plan at that point, before any credit is spent, with requests such as `"do it as 3 shorter segments"` or `"pad each to 15s"`.